A dental office administrator has to work out which website fixes she can fit in between patients and which need a bigger block of time or outside help.

The effort scale in the seo-ai-visibility audit checklist, part of Anthropic's Small Business plugin, sorts findings that way. Every finding gets an effort score alongside its impact score, and there are three levels.

Small effort means one file or one field, in under an hour. Medium effort means a page rewrite or a batch of edits. Large effort means structural work: new pages, a template change or a developer.

By those definitions, correcting one field with the office's phone number is small, rewriting the teeth-whitening page is medium, and adding new pages for each treatment is large. Effort is the second consideration, because the checklist ranks findings by impact first.